**Q: Our accountant is about to receive the first Azure bill since we adopted Claude in Microsoft Foundry. What should I tell her to look for?**

Tell her to look for one line item in CCUs. Claude in Microsoft Foundry bills through the Azure Marketplace in Claude Consumption Units (CCUs), and the Azure bill carries all of that usage as a single CCU line rather than as token counts.

If she also has access to Azure Cost Management, she'll find Claude usage there as aggregated CCUs. Converting is simple, since each CCU is $0.01 USD: a line showing 6,200 CCUs corresponds to $62.00 of fees before tax.